A turn in a TypeScript Agent SDK session doesn't have to wait for a slow Bash command or subagent to end. Once the task is moved to the background, Claude gets a running-in-the-background result for that tool call straight away and continues the turn. The finish is announced separately, through an `SDKTaskNotificationMessage` from Claude Code. This sequence follows a call to the `Query` method `backgroundTasks(toolUseId?)`, which needs TypeScript SDK v0.2.139 or later.